"Difficulty comes from the problem, not the prompt" is a task-design check in `references/audit.md`, the Phase 1 eval audit checklist of the eval-audit-and-sweep skill from Anthropic's "Picking the Right Model" workshop (cwc-workshops repository). It directs Claude to check whether tasks that look hard are really just worded obscurely. If the underlying problem turns out easy once decoded, the score measures prompt-deciphering rather than the target skill. In that case the checklist has Claude suggest a rewrite that states the problem plainly and lets the problem itself be hard.